Engineers who want to go from reading a ticket to having a reviewed pull request, using Claude Code, can do so in a single 90-minute online session that costs nothing. Anthropic runs this session on multiple dates. Its full title is "Claude Code, Level 1: From Ticket to Pull Request", and it is a free virtual workshop.